**Set monthly spend limits** is the part of the Claude Tag launch step where an Owner caps how much of the organization's usage balance Claude in Slack can use each month. The options are `$500`, `$1,000`, `$2,500`, `$5,000`, **Unlimited**, and **Custom**, which takes a US-dollar amount up to `$1,000,000`. Unless the organization already has a Claude Tag spend limit, `$2,500` is preselected. The picker is absent when setup included the **Buy usage credits** step; in that case the limit is set after launch at `claude.ai/admin-settings/usage/claude-tag`.